**Q: So 65% of Canva's staff use Claude every single day?**

Not quite. The figure in Anthropic's customer story is that 65% of Canva team members reported using AI to increase productivity and effectiveness either "everyday" or "often." It is self-reported, it refers to AI rather than Claude alone, and it combines those two frequencies. The story describes efforts that contributed to it. Canva has internal Slack channels for sharing AI success stories, where, Canva's Samantha Garrett said, people regularly post videos showing "here's this cool thing I did with Claude." Canva University, the company's internal education team, also put together "AI school" content to help employees learn and implement AI.